**Every request after compaction begins with the same summary. How do I get a cache breakpoint to cover it?**

Set `cache_control` on the `compaction` block itself. That block is what on-demand compaction returns on the Claude Messages API (beta, header `compact-2026-09-04`), and it goes first in `messages` in place of the turns it summarizes. With `cache_control` on it, the prompt caching breakpoint falls after the summary.

Leave the block's `content` and `signature` untouched, since changing either causes a 400 error. When you estimate request size with caching on, remember that `input_tokens` counts only tokens after the last breakpoint, so add `cache_read_input_tokens` and `cache_creation_input_tokens` too.